A ceramics studio's glaze-recipe agent has run on self-hosted Claude Managed Agents 0.14.0 under Docker Compose, with a hand-written extra Compose file and several mounted folders. The developer wants a complete list of edits so that her additions keep working after the upgrade.

The list applies to upgrades from 0.15.0 or earlier on Docker Compose when you added your own Compose files or mounts. The new release keeps its Compose files one level down in `compose` and uses different paths inside containers. Four changes go in the new `.env`, `compose.config.yaml`, and Compose files:

1. Relative paths in your own Compose files: `./bin`, for example, becomes `../bin`.
2. The server's service in your own Compose files: `cma-onprem` becomes `cma-server`.
3. `/etc/cma-onprem/` container paths become `/etc/cma-server/`.
4. `/run/cma-onprem/` container paths become `/run/cma-server/`.

Without these, the server can't find her files. Host paths in `volumes:` lines must not be renamed.